**Worked example: four items against a fintech watchlist**

Suppose a user with a fintech watchlist, where open banking is an always-material category, runs the reg-feed-watcher skill from the regulatory-legal plugin in Anthropic's claude-for-legal repository. The skill sorts regulatory items into materiality tiers, and this pull returns four items.

**An enforcement action in the user's sector.** A sector match makes it material. Had it matched only a related practice, it would be review-worthy, and with neither match it would be FYI or skipped.

**A routine settlement.** It is skipped. A novel theory or a big number would have made it review-worthy.

**An ANPR on open banking.** An Advance Notice of Proposed Rulemaking is a pre-rule item, as is a Request for Information (RFI), and the skill bars the "always material" tier for both. Because this notice touches an always-material category on the watchlist, it becomes review-worthy. Its digest entry carries the line: "Pre-rule. Comment deadline [date]. Route to `/regulatory-legal:policy-diff` only as a pre-positioning analysis (no compliance gap yet)." The line steers policy-diff toward its compressed pre-positioning branch and away from a full gap-closure diff.

**A speech.** Assume it lands at FYI.

Step 3 (Enrich) then applies to the two items above FYI. The enforcement action and the ANPR each receive a one-line summary of what changed, a relevance hook saying why it might matter to the user's practice, a source link, and an effective date or comment deadline where one applies. The speech is counted and gets no summary.

With items above FYI present, the digest goes to the chat and also to a Markdown file, unless the user's CLAUDE.md explicitly sets `Digest output → chat only`. The file is written to the configured `Digest output path`, or to `~/regulatory-legal-digests/reg-digest-YYYY-MM-DD.md` when none is set.